Meeting prep, talent sourcing, lookalikes and org charts each appear among the guided skills of one Claude marketplace plugin, alongside prospecting, CSV enrichment, outreach and sequences. A ninth area, orchestrating a customer relationship management (CRM) system, is optional and depends on a CRM MCP that has been connected separately. Together these make up the 9 guided skills included with the FullEnrich plugin.